claude-md-improver is a skill included in the CLAUDE.md Management plugin from the Claude marketplace. It scans a repository to find all of its CLAUDE.md files, which hold the project's memory, and then evaluates those files against quality criteria. The plugin's listing names four criteria: commands, architecture, gotchas and conciseness.